# Worked example: a Claude Tag routine stops calling an external API

An organization on the Enterprise plan uses Claude Tag in Slack. A routine set up in one channel has been calling an external API on each run. One week, members report that Claude now says a permission check blocked the call, both in the routine's runs and in channel threads. The routine runs on a model other than Claude Sonnet 5.

**Step 1: identify what does the blocking.** Claude Tag channel sessions and routines run in auto mode, in which Claude's permission checker reviews each action and can stop it. The checker runs on Claude Sonnet 5, whichever model the session or routine itself uses.

**Step 2: find what changed.** On the Enterprise plan, an admin can turn a model off for the whole organization. In this example, an admin had turned off Claude Sonnet 5. While that model is off, the checker blocks actions it would otherwise allow. Actions named by an auto mode allow rule still run, which is why a second routine covered by such a rule kept working.

**Step 3: restore the model.** An Owner or Admin opens the **Models** page at `claude.ai/admin-settings/models` and turns Claude Sonnet 5 back on under **Model access**. Members here use personal connectors in channels, so the admin turns on Claude Opus 5 on the same page.

**Step 4: leave the rest alone.** Sessions and routines keep running on the models chosen for them, and existing auto mode allow rules can stay.

**Step 5: confirm.** A routine picks up the change on its next run. On that run, the API call that the checker had been blocking completes.